A turn that yields thinking but no text answer can occur late in a long Claude API conversation. Earlier tools, messages and tool results fill most of the available space, and the new thinking block uses up the rest before the text begins. The cause of this truncation is the context window limit, which covers both the input and the output being generated.